**Q: Found `input_tokens * 0.000004` in a colleague's Claude script. What is that magic number, and can I reuse it for any model?**

It is the per-token input price of `claude-opus-5-6`: $4 per 1M tokens divided by 1,000,000. The script estimates a Claude API request's input cost before sending it, by counting tokens with the Python SDK and multiplying by that price:

```python
count_response = client.messages.count_tokens(
    model="claude-opus-5-6",
    messages=messages,
    system=system
)

estimated_input_cost = count_response.input_tokens * 0.000004  # $4/1M tokens
print(f"Estimated input cost: ${estimated_input_cost:.4f}")
```

A count of 25,000 tokens gives $0.10. The constant belongs to that one model, so substitute the right input price elsewhere: `claude-sonnet-5-6` at $2.00 per 1M tokens works out to `0.000002`. The estimate covers input only, and output tokens have their own price.